The `customer-inquiry-intake` skill in Anthropic's Claude for Manufacturing plugin deliberately scores bids on actual cost rather than standard cost. Standard cost is what a job was planned to cost. Actual cost, recorded on a closed work order, is what the job did cost, and it shows whether the last job of that kind made money. The skill's bid/no-bid reference illustrates the point with a part family that consistently runs 30% over standard: the plant loses money on it every time it wins, and standard cost will never say so.